A tester types an option at the end of a command for one of the claude-for-msft-365-install plugin's shell scripts, forgets the value that should follow it, and gets the prompt back with no message at all.

The plugin's `verify` skill lists this among its gotchas and says to probe the argument parser. When `--flag` is the final argument, `shift 2`, which drops the flag and its value from the argument list, fails because only one argument remains. Under `set -e`, which stops a script when a command fails, the script exits 1 with no output.

The fix that the skill names is a guard on each flag, checking that at least two arguments remain:

```bash
[ $# -ge 2 ]
```

To probe a script, the tester passes each flag as the last argument and looks for the silent exit.